In a math tutoring console written in TypeScript, the model's reasoning and its final answer run together on screen. The developer has been guessing where one ends and the other begins by searching the text for phrases like "the answer is".

The Claude API stream marks these boundaries itself. A response is made of content blocks, and a `content_block_start` event announces each new one. Its `event.content_block.type` field tells the kind, such as `"thinking"` or `"text"`. Because this event comes before the block's deltas (the incremental pieces of content), it is the place to print a label.

```typescript
const stream = client.messages.stream({
  model: "claude-opus-5-6",
  max_tokens: 64000,
  thinking: { type: "adaptive", display: "summarized" },
  messages: [{ role: "user", content: "Analyze this problem" }],
});

for await (const event of stream) {
  if (event.type === "content_block_start") {
    switch (event.content_block.type) {
      case "thinking":
        console.log("\n[Thinking...]");
        break;
      case "text":
        console.log("\n[Response:]");
        break;
    }
  }
}
```